**System cards are just test results, right? I'm after the decisions on how Claude Fable 5 and Claude Mythos 5 were deployed, so I figured I'd skip it.**

Skipping it would mean missing what you're looking for. The system card for Claude Fable 5 and Claude Mythos 5 has two kinds of content. Safety evaluations are one of them. The other is the deployment decisions made for the two models.

Both models share that one document, so there's a single link to read: https://www.anthropic.com/claude-fable-5-mythos-5-system-card. As background, Claude Mythos 5 is the same model as Claude Fable 5, but it is available only to organizations verified through Anthropic's verification programs, such as the Cyber Verification Program. To request access, an organization applies to the program that covers its use case.